**Q: We've got Design and Slides working in Claude Desktop through our provider. I assume any version that supports the beta can follow our design system too?**

That assumption is mistaken, because design systems have a higher version requirement. The Design and Slides beta on Claude Desktop with a third-party provider, announced November 19, 2026, is available from version 4.16336.0, but Claude can follow a design system only on Claude Desktop version 5.11492.0 or later. On a qualifying version, the design system can reach Claude by two routes: you add one on your own computer, or an admin publishes one as a plugin. If your installation is older than 5.11492.0, it needs an update before either route works.